An administrator who wants to tag a classic claude.ai project through the beta project tag endpoints needs its ID first, and so does anyone tagging a large batch of projects. Three places supply those IDs. One is in the claude.ai interface: Export CSV on the spend by project or tag page. The other two are APIs, namely the Claude Enterprise Analytics API and List projects in the Compliance API.